A system administrator reboots the host that runs a monitoring agent every Sunday night. On Monday he compares logs by hand to work out whether the agent missed alerts during the downtime.

If the agent's client uses MCP Events, the Model Context Protocol (MCP) extension in Beta for subscribing to upstream events, resumption is part of the protocol. The client stores a cursor, a marker of its position in the event stream, after each delivery. Following a disconnect or a restart, it resubscribes with that stored cursor and continues from there.

The server isn't always able to serve from the stored position. When it can't, it says so with `truncated: true`, and the client knows that events were skipped. The administrator can limit the manual comparison to those cases. Replay is optional per event type; one that returns `cursor: null` always starts from now, and events in a gap can't be recovered.